The fact-gathering step of the legal-clinic draft skill, in Anthropic's claude-for-legal repository, tells Claude to read the intake summary or case notes and check each fact the document needs. For every fact, Claude records whether the clinic has it and where it comes from: intake, a client document, or still to be obtained. Required facts that are missing are not guessed. They are marked with a flag, for example:

```
[FACT NEEDED: client's entry date — get from I-94 or ask client]
```